**99% of issues: the missing Windows message loop**

A missing Windows message loop accounts for 99% of issues with the Zoom Meeting SDK for Windows, by the count of the skill that documents it, and the visible symptom is callbacks that never fire. The fix is a loop that retrieves and dispatches pending messages, with a core like this:

```cpp
while (PeekMessage(&msg, NULL, 0, 0, PM_REMOVE)) {
    if (msg.message == WM_QUIT) {
        g_exit = true;
        break;
    }
    TranslateMessage(&msg);
    DispatchMessage(&msg);
}
```

The figure, and the ranking of this as the most critical issue from real debugging, come from zoom-meeting-sdk-windows in the Zoom plugin of anthropics/knowledge-work-plugins.